# Locating a fault from the MCP tunnel proxy's position

In Claude Enterprise, an MCP tunnel's proxy stands between two parties: Anthropic, which must accept the proxy's certificate, and the MCP servers that its routes point to. Each log message indicates where to investigate. (Research preview tunnels in claude.ai follow this guidance only on release 3.0.0 or later.)

Two messages concern the path toward the server. After `upstream connection failed` or `DNS lookup failed`, examine the host and port in the route, then DNS, then any firewall or network policy. The vantage point for all of these checks is the proxy's own pod or container.

`IP validation failed` concerns the address behind the server's hostname. A lookup such as `dig +short docs-mcp.example.corp` shows that address when it runs on the proxy's host or, for Helm, in a pod in the cluster. Validation stays on, and a further address range is allowed only for an address that proves legitimate.

A third case points at the server itself. When `request completed` carries status 421 or a redirect, the server answered and the proxy passed that answer back without altering it. The remedy lies in the server's settings or the connector URL.

Toward Anthropic, `tls handshake failed` on each request signals a rejected certificate, although a single line during a reconnect is normal. One cause to check is a certificate authority (CA) that isn't active on the tunnel. Printing the CA fingerprint and comparing it with **Certificates** on the tunnel's page tests for it. An Owner can add your own CA if it was never added, while a CA that was revoked or has expired has to be replaced.